Some of an end customer's requests might still succeed on Claude Platform even though Anthropic is limiting how it serves them. That state, which lasts until the measure ends, is a restriction on their user profile. The stricter case has no end date and nothing the end customer can do to clear it: Anthropic no longer serves them where the measure applies and doesn't plan to resume there. That case is a ban.